**Reference implementation versus conformance test in SEP-2484**

SEP-2484 (created 2026-03-27) holds that a reference implementation is insufficient for a Model Context Protocol (MCP) proposal. A reference implementation proves that the feature can be built, and it represents one valid interpretation. A conformance test defines what every implementation must do by expressing the normative requirements as executable assertions. SDK maintainers in any language get an executable target from it, and a disagreement with the test can surface an ambiguity in the specification itself.